**The Blackbaud plugin for Claude: an overview**

The Claude marketplace on claude.com lists a plugin named Blackbaud, whose tagline is "Search, explore, and query Blackbaud data". Its purpose is to let a person query, explore and combine Blackbaud data directly from Claude.

The piece that supplies the data is called the Blackbaud MCP server. As the marketplace listing describes it, this server brings a user's nonprofit data into Claude's AI workspace. The listing names three kinds of information that the server surfaces securely: constituent details, event records and donation insights. It also says that reaching this information takes no programming, or in its own words, that it happens "without writing a single line of code".

Interaction takes the form of ordinary questions. The listing tells users that they can ask natural questions and get live answers, and it credits two things with powering those answers. One is Blackbaud's SKY API and the other is the MCP integration.

Each of these claims answers a different practical question. The data involved is the user's own nonprofit data in Blackbaud. The place where the work happens is Claude. The method is a natural question, with no code required, and the answers that come back are described as live. The statements about security, live answers and the absence of code are made by the listing itself, which offers an "Add to Claude" link that opens in a new tab.